The `none` subcommand of the matter-workspace skill, in the privacy-legal plugin of Anthropic's claude-for-legal repository, detaches the user from any active matter, a matter being one client or engagement's workspace.

```
/privacy-legal:matter-workspace none
```

It sets `Active matter:` in the practice-level CLAUDE.md, the plugin's practice profile, to `none — practice-level context only`, and it confirms this with the user.